**Mock interview: operating Claude Managed Agents sessions**

*A session is an hour into its work and needs one more MCP server. What do you do?*
Send a session update. The session-local `agent.mcp_servers` and `agent.tools` can both be overridden, as can `title` and `metadata`, which holds at most 8 user-provided keys. If the server needs credentials from a vault that was never attached, the update cannot help, because `vault_ids` is accepted only at creation and an update containing it is rejected.

*A product manager wants the agent's reasoning displayed from `agent.thinking` events.*
Those events cannot supply it. Extended thinking is on by default, yet the events report progress only and contain no thinking text. They can drive a "thinking" indicator.

*Someone archived a session by mistake. How do you restore it?*
You cannot, because archiving is not reversible. The session survives as read-only. Deleting is harsher: the session, its event history, its container and its checkpoints are all removed permanently.

*Show the commands.*
These are usually run from a terminal with the `ant` CLI, not from application code:

```sh
ant beta:sessions retrieve --session-id "$SID"
ant beta:sessions archive --session-id "$SID"
ant beta:sessions delete --session-id "$SID"
```

The first fetches the session, the second makes it read-only, and the third erases it.

*A colleague sees "Session not found" in the Anthropic Console and blames your cleanup.*
Look at the link first. A trace URL using `default` as the workspace produces that page when the session lives in a different workspace. There is no automatic redirect and no workspace-agnostic route, but the **Search workspaces** button on the page finds the session.